**Nested ranges in Anthropic's IPv4 address plan**

In CIDR notation, a shorter prefix describes a larger block, so a `/20` holds two `/21` blocks and a `/21` is larger than a `/23`. Anthropic's fixed addresses, which don't change without notice (some traffic uses other addresses), include two cases of nesting, and the two have different consequences for a firewall.

The terms follow Anthropic's perspective. *Outbound* addresses are the sources from which Anthropic connects to your systems, an MCP server being one example. *Inbound* addresses are the destinations to which your network connects.

**Nesting within one direction.** The outbound range `153.61.208.0/20` splits into `153.61.208.0/21` and `153.61.216.0/21`. All three describe traffic in the same direction, so a single rule for the `/20` admits both halves. The other outbound range, `160.79.104.0/21`, carries a mix of traffic, and a rule for it alone admits neither half.

The halves serve different purposes:

| Kind of traffic | Possible source ranges |
|---|---|
| File downloads | `160.79.104.0/21` or `153.61.208.0/21` |
| Git hosts, connectors, webhooks, inference hooks, encryption key services, identity federation, OpenTelemetry trace deliveries, Claude Tag's connected services | `160.79.104.0/21` or `153.61.216.0/21` |

A given kind of traffic can arrive from either range in its row, and the table doesn't list every kind.

**Nesting across directions.** The inbound range `160.79.104.0/23` is a subset of the outbound range `160.79.104.0/21`, and Anthropic intends this. Here containment saves no work, because a firewall rule for one direction doesn't cover the other. A network that both accepts webhooks from Anthropic and restricts its own outgoing calls to the Claude API needs separate rules for the two directions.